The effort parameter lets a developer decide how many tokens Claude spends when answering. On Claude Models on Google Cloud (Anthropic managed), it is available through both the Messages API and Managed Agents, and the models are the same for each: Claude Fable 5.2, Claude Mythos 5.2, Claude Fable 5.1, Claude Mythos 5.1, Claude Fable 5, Claude Mythos 5, Claude Opus 5.6, Claude Opus 5.5, Claude Opus 5, Claude Opus 4.8, Claude Opus 4.7, Claude Opus 4.6, Claude Opus 4.5, Claude Sonnet 5.6, Claude Sonnet 5.5, Claude Sonnet 5, Claude Sonnet 4.6 and Claude Haiku 5.5.